An hour before his session, a facilitator finds that he cannot sign in to the control page of his Agent Battle event server, part of the Claude Managed Agents workshop in anthropics/cwc-workshops. He configured only `WORKSHOP_KEY`, the secret shared with participants' bots, and assumed it would let him in.

It does not. `/admin` and `/api/admin/*` use a separate facilitator key, `ADMIN_KEY`, which is required. When `ADMIN_KEY` is unset while `WORKSHOP_KEY` is set, the server generates an unguessable ephemeral key, and the admin panel stays unreachable until a key is set explicitly. The server never falls back to the workshop key.

His fix is to set one in the server's environment and save the value:

```bash
ADMIN_KEY=$(openssl rand -hex 16)
```

The key must be kept private and distinct from `WORKSHOP_KEY`, which every participant receives.